No one touched the repository, but a film festival's Terraform applies for the programming team's Slack workspace now end in `runner_pool_restricted` every time. The developer tries emptying the settings as a reset, and that fails as well.

An organization owner moved the workspace onto a restricted runner pool. In Claude Tag, whose API is in beta for Claude Enterprise organizations only, an apply that would change or clear such a pool's ID fails with this code and stores none of that resource's changes, even unrelated ones. First applies and `settings = {}` are covered too. After such a move, each apply for that channel or workspace fails until `environment_id` names the pool.

The developer reads the `ccpool_` ID from `settings.environment_id` on the workspace data source, sets `environment_id` to it, and applies again.